**Zoom meeting UUIDs: when is double-encoding needed?**

Double-encoding is required in two cases in the Zoom REST API: when the meeting UUID starts with `/`, and when it contains `//`. Double-encoding means that the UUID is encoded once and the result is then encoded a second time. The Zoom plugin's `build-zoom-rest-api-app` skill lists this among its critical discoveries and frames it as a requirement for certain UUIDs, namely those matching either pattern. A meeting's UUID is a different identifier from its Meeting ID, and the skill covers that distinction together with the encoding rule in `concepts/api-architecture.md`.